Two edits are proposed for a wine-pairing assistant built on the Claude API. One adds three paragraphs of background on grape regions. The other has Claude query the cellar tool once more before every answer. The team fears the long text and waves the one-line rule through.

The measured numbers point the other way. In one decomposition of a Claude app's per-case cost, a single extra tool round added roughly a third of that cost. Longer but inert prompt text, meaning text that triggers no action, was nearly free.

That second result holds only when the text is cached. To confirm caching, the team checks that cache breakpoints are set, that the cached prefix contains no dynamic content, and that `cache_read_input_tokens` is nonzero in responses. Both edits should then be measured on the team's own eval, since the one-third figure comes from a single decomposition.